A Claude Team or Enterprise plan keeps the same total number of seats after someone is taken off the team, because the vacated seat is simply freed for reassignment. The departing person's access to the organization ends at once. Should they return, adding them again under the email address they used before preserves their account history. All of this follows from removing a member.